A quarter more than base input price, or twice that base price: those are the two rates for putting a prefix into Claude's prompt cache. The lower rate, 1.25×, buys an entry that lives 5 minutes. The higher rate, 2×, makes sense when requests come in bursts and the entry has to outlast the pauses, provided enough later requests read it to earn back the doubled write. That 2× option is the 1-hour TTL (time to live), requested with `"cache_control": {"type": "ephemeral", "ttl": "1h"}`.